**A "ready" message appears again in the middle of a live feed**

Amara maintains a desktop agent that holds one long connection open and receives build-failure alerts as they happen. Her logs show the kind of message she saw at the start arriving again hours later, and she suspects a server bug.

This can be expected behavior in push mode of the Model Context Protocol (MCP) Events extension (SEP-3415, created 2026-10-05, status Final). Push mode uses `events/stream`, a long-lived request that delivers events as notifications. When events have been skipped, the server reports the gap with this notification:

```
notifications/events/active {cursor:<fresh>, truncated:true, _meta.subscriptionId}
```

It is sent initially, and again mid-stream if a gap occurs. The `cursor` is the new opaque position the server can serve from, which her agent should persist. Delivery continues on the same stream, so Amara's code does not close it or open another.